Connections in Claude, such as those to Messages or Notes, each expand what Claude can access and where it can do work. The user stays in control of that access. Claude only reads the conversations that the user allows it to read, and it only saves to apps the user has connected, when it has been granted permission.